Easy files produce a clean diff and make a stress test useless, so the files used to test a migration rulebook should be the ones touching the most risky rule sections and gap inventory rows. Scoring on that basis, with file:line proof, yields a report saved under `migration/stress-test/`. Since in-loop commits are deliberately denied, the report's commit waits in a queue for the human at the gate. This selection method belongs to the stress-test prompt of Anthropic's Claude Code Migration Kit, `prompts/03-stress-test.md`.